**Q: I thought "Auto" in Cowork just meant Claude skips all checks and does whatever. Is that right, and how do I tell when our org turned it on or off?**

That isn't what it means. In Cowork's "Auto" permission mode, members let Claude approve its own actions after a safety check. The mode that lets Claude act without asking for approval is a different one, named "Act without asking". "Auto" can be enabled or disabled for the organization, and once it is disabled, members can no longer let Claude approve its own actions. In the Claude API's compliance activities feed (`GET /v1/compliance/activities`), look for `org_cowork_auto_mode_enabled` when it was turned on and `org_cowork_auto_mode_disabled` when it was turned off.